**Q: With the Zoom Video SDK UI Toolkit, I believe every show/hide component method needs a container, including the one that hides everything. Correct?**

Not quite. Four pairs of show/hide methods each take a container, but `hideAllComponents()` takes no argument. The pairs cover the chat, users, controls and settings components of Zoom's prebuilt video UI library. The `ui-toolkit/web` skill in the partner-built Zoom plugin (anthropics/knowledge-work-plugins repository) lists them as follows:

```javascript
uitoolkit.showChatComponent(container);
uitoolkit.hideChatComponent(container);
uitoolkit.showUsersComponent(container);
uitoolkit.hideUsersComponent(container);
uitoolkit.showControlsComponent(container);
uitoolkit.hideControlsComponent(container);
uitoolkit.showSettingsComponent(container);
uitoolkit.hideSettingsComponent(container);
uitoolkit.hideAllComponents();
```

That makes eight methods with a container parameter and one without. To hide only the chat, call `hideChatComponent(container)`. For all components, call `hideAllComponents()` with empty parentheses.